**Will the launch-your-agent skill build a UI for my agent as part of the first version?**

Not by default. In the `launch-your-agent` Claude Code skill for Claude Managed Agents, a UI of that kind is called a "generated interface". The term covers graphical output, a results viewer over the Files/Sessions API, or a way to interact with the agent, whichever suits the need. The repository's CLAUDE.md lists it as a standard tailored-extension offer, meaning an upgrade suggested to fit the founder's use case. It is never a default for v0, the first scoped version that the skill launches and grades.